One virtual machine hosts a veterinary clinic's appointment-reminder agent, on self-hosted Claude Managed Agents 0.17.0 with Docker Compose. The contractor preparing the upgrade finds the publicly known sample server API key, which blocks startup after upgrades from 0.17.0 or earlier.

In a terminal with `ANTHROPIC_BASE_URL`, `ANTHROPIC_API_KEY` and `ANTHROPIC_AUTH_TOKEN` unset:

1. Stop clients and your own workers. Wait 1 minute longer than `CMA_SANDBOX_MAX_IDLE` in the running release's `.env`, 2 minutes by default, so that sandboxes save their memory store files.
2. Generate a key with `openssl rand -hex 32`, and set it as `CMA_SERVER__API_KEY` in both the old and the new `.env`.
3. In the running release's Compose directory, save the logs and then restart. The restart erases the logs, which are needed to check for misuse.

```bash
docker compose logs --no-color > incident.log
docker compose up -d
```

4. Give clients the key, then start them and your workers again.